**Writing a parser for Claude Platform user profiles. Are the entries in `programs` optional, appearing only once a customer gets approved?**

They're always present. `programs` has one key per Anthropic program, and each user profile (the record identifying one of your end customers to Anthropic) has all of the keys, whether the program applies or not. Two examples are `cyber` and `efs`, which is short for Enterprise Frontier Safeguards.

A key's presence therefore tells you nothing, and your parser should branch on the value. That value is either `null` or an object with a `status` of `active`, `pending` or `rejected`. If part of your stack uses the C# or Go SDK, expect capitalized names there: the field is `Programs`, and the keys are `Cyber` and `Efs`.